A spec drafted by Claude lands in front of a product owner at a museum's digital team, with a concern flagged about the brand guidelines. What should she check before passing it on? In the Design stage of Anthropic's AI-native SDLC playbook, she reviews the spec against the idea in `intent.md`, the originator's proto-spec. She asks whether the spec solves the stated problem and whether the open questions from `intent.md` are answered or carried forward. Flagged concerns come first, because they are the points an analyst would have escalated, and she resolves each one with its policy owner before engineering sees the spec. She then commits `spec.md` alongside `intent.md`, so the file pair records what was asked for and what was decided.